**Deciding whether Claude Desktop sessions reach your phone**

Whether new Claude Code sessions in Claude Desktop connect to your other devices, and whether those devices can start a session, is decided in the app's settings. Open **Settings > Code**, or **Settings > Claude Code** if that is the label you have. The control there is usually the **Use Remote Control from your phone and other devices** dropdown. If the page has an on/off switch instead, it governs whether new sessions connect, and its label is **Connect new sessions to Remote Control**.